**I assumed I'd need a volume mount for `/mnt/memory` in my per-session Docker containers, or the agent's memories vanish with the container. This is Claude Managed Agents with a self-hosted sandbox. Correct?**

No bind mount is required. The image does need `/mnt/memory` to be writable, because the SDK's `EnvironmentWorker` creates a directory there for each memory store attached to the session. Persistence doesn't depend on that directory surviving, though. The store itself is held by Anthropic, and the worker uploads the agent's changes before the sandbox exits.

Leaving the directories inside the container also spares you housekeeping: once the sandbox is discarded, nothing remains on the host to clean up. If you stop a container early, use a signal that the entrypoint converts to cancellation, so that the upload happens.